The `thinking-binding-controls-2026-08-01` beta header enables a way past prefix check failures on Claude Fable 5.2 and Claude Mythos 5.2. That check returns a 400 error when content before a thinking block has changed. With the header sent, include this setting, shown as a fragment of the request:

```json
{"thinking": {"block_binding": {"prefix_mismatch_behavior": "drop_block"}}}
```

The Claude API then discards the affected thinking blocks and continues, naming each one in a top-level `input_transformations` array in the response. Use this only until the edit is fixed, since dropped blocks can raise output tokens.